A cheaper prompt, effort level or model is useful to a Claude app only if quality holds. To test that in an eval-driven cost search, state in advance how far the score may sit from the current configuration's score, then run the candidate and check whether its held-out score falls inside that range. This check against the incumbent is the quality-band gate, one of three gates that every adopted change must pass.